**Does `claude -p --bare` still clean up old transcripts?**

*I run Claude Code from scripts with `claude -p --bare`. Old session files under `~/.claude` seem to stick around. Is cleanup broken?*

It isn't broken. Claude Code has an age-based retention sweep that deletes session data such as transcripts once the files are older than the `cleanupPeriodDays` setting (30 days by default). A session started with `claude -p` and the `--bare` flag, known as bare mode, skips that sweep. The skip applies to that session: Claude Code simply doesn't run the sweep while it's in bare mode. So if your scripts invoke Claude Code like this, don't count on those runs to remove aged-out files:

```bash
claude -p --bare
```